A developer maintaining a fork of a manufacturing plugin wants to know where to spend her review time, and where the plant's clock settings end up being stored. In the Claude for Manufacturing plugin (in the anthropics/claude-plugins-official GitHub repository), the `onboarding` skill's reference file `time-config.md` answers both questions. It names cross-system timestamp alignment and shift-boundary definition as the highest-risk correctness issues in the build. Its time interview and offset self-check are the only place where these two things get established, which is why they have their own file and are not a few paragraphs in the skill body. Whatever the interview learns is written to the source clock table under `## Plant context` and to the site blocks, in the way `config-profile.md` describes.